**Pushing a hook or env var to a broad Claude apps gateway policy**

Adding a new entry under `hooks`, or any `env` variable that triggers approval, to a broad Claude apps gateway managed policy affects every developer the policy matches. Each of them sees Claude Code's security approval dialog in their interactive sessions. A session that is already running shows the dialog on its next hourly poll. For developers without a running interactive session, it appears at their next interactive startup.